**The `match command:` skeleton for text editor calls (Python)**

`match command:` is the core of a Python handler for the Claude API text editor tool (`str_replace_based_edit_tool`). The function receives a `tool_use` block, pulls two values from its `input`, and branches:

```python
def handle_editor_tool(tool_call):
    input_params = tool_call.input
    command = input_params.get("command", "")
    file_path = input_params.get("path", "")

    match command:
        case "view":
            # Read and return file contents
            pass
        case "str_replace":
            # Replace text in file
            pass
        case "create":
            # Create new file
            pass
        case "insert":
            # Insert text at location
            pass
```

Each `pass` is a placeholder that the developer replaces with real file logic. A missing `command` or `path` falls back to an empty string.